A security team may need to know which permission mode applied when Claude Code checked a given tool call, including a call made by a subagent. Claude Code's OpenTelemetry events answer this through `tool_decision`, the event that records allowed and denied calls. The two key attributes for the query are the per-session identifier `session.id` and the attribute that names the mode, `permission_mode`.